# Worked example: reading versions and timestamps of a Bedrock agent

A team uses Claude Managed Agents (beta) on Amazon Bedrock and wants to know which agents created in March 2026 have been changed since. The List Agents endpoint, on the host `https://bedrock.$AWS_REGION.amazonaws.com`, accepts two date-time bounds on creation time:

```
GET /anthropic/v1/agents
  created_at[gte] = 2026-03-01T00:00:00Z
  created_at[lte] = 2026-03-31T23:59:59Z
```

Since both limits are inclusive, an agent created at exactly midnight on March 1 qualifies, and so does one created at 23:59:59 on March 31.

Suppose one returned item includes these fields:

```json
{
  "id": "agent_011CZkYpogX7uDKUyvBTophP",
  "created_at": "2026-03-15T10:00:00Z",
  "updated_at": "2026-04-02T08:30:00Z",
  "version": 3
}
```

**What `version` says.** Numbering begins at 1 and goes up when an update changes the agent. In the list of agents the number is the agent's current version, so this agent now stands at version 3 and has been changed since it was created. An item that showed `1` would be unchanged.

**What the timestamps say.** `created_at` records when version 1 was created, which was March 15. `updated_at` records when the version on display was written, so version 3 dates from April 2.

**How the version list would differ.** In the list of an agent's versions, each item shows a different version of the same agent. All of those items would repeat `2026-03-15T10:00:00Z` as `created_at`, because that value is identical on every version, while each `updated_at` would give the moment that particular version was written.